# Worked Example: One Template Through Four Python Helpers

The Claude Cookbook notebook on synthetic test data (August 16, 2024) prepares text for a Claude API prompt with small Python helpers. This example traces a template whose variables, the placeholders in double curly braces, are `animal` and `topic`.

```python
template = "Write a paragraph about the {{topic}} of the {{animal}}."
```

`extract_variables(template)` runs `re.findall(r"{{([^}]+)}}", prompt_template)` and wraps the matches in a set, here containing `"animal"` and `"topic"`. Passing the template to `construct_variables_names` joins that set with `"\n"`, giving one name per line.

Next comes the variables block for the synthetic test data prompt, which holds one XML tag per variable.

```python
def construct_variables_block(prompt_template):
    variables = extract_variables(prompt_template)
    output = ""
    for v in variables:
        output += f"<{v}>\n"
        output += f'[a full, complete, value for the variable "{v}". (You do not need to repeat the variable name inside the tags.)]\n'
        output += f"</{v}>\n"
    return output.strip()
```

The `animal` part of its output reads:

```
<animal>
[a full, complete, value for the variable "animal". (You do not need to repeat the variable name inside the tags.)]
</animal>
```

The fourth helper takes a dictionary of values instead of a template.

```python
def construct_example_block(variable_dict):
    output = "<example>\n<variables>\n"
    for k, v in variable_dict.items():
        output += f"<{k}>\n{v}\n</{k}>\n"
    output = output.strip()
    output += "\n</variables>\n</example>"
    return output
```

Given `{'animal': 'cat', 'topic': 'movement patterns'}`, it returns XML with every tag and value on a separate line:

```
<example>
<variables>
<animal>
cat
</animal>
<topic>
movement patterns
</topic>
</variables>
</example>
```